**Questions about paying for the longer Claude prompt cache**

*What separates the two durations?*
Prompt caching on the Claude API stores the prefix of a request (its unchanged opening part) so that later requests can read it at a reduced price. The default entry lasts 5 minutes and costs 1.25x the input price to write. The 1-hour entry costs 2x the input price to write. On either one, a miss bills the entire prefix at the write price instead of the read price.

*Is 1 hour a safe choice for a fast agent loop?*
It wastes money there. When turns land seconds apart, the 5-minute default is the setting to use on any Claude model. With no pauses, Anthropic measured the default at about 19% cheaper than the 1-hour setting on Claude Sonnet 5.5, and about 15% to 18% cheaper on Claude Opus 5.5.

*Does it help when users disappear for an afternoon?*
No. A gap longer than an hour outlasts both durations, so the prefix is written again in either case, and the 1-hour setting does that at 2x. If about 60% or more of your pauses longer than 5 minutes also pass the hour mark, stay on the 5-minute default, whatever the model.

*Can I start at 5 minutes and move up later?*
You can, but the move costs one full re-write, so settle the duration when the conversation begins. In Anthropic's test on Claude Opus 5.5, the first turn added at 1 hour to a conversation cached at 5 minutes wrote the whole 100,000-token prompt again for $0.80 USD. A turn that read the cache cost $0.02 USD of input.